An agent running on Claude Opus 5.6 or Claude Sonnet 5.6 can lose a tool result it still needs, because these two models aren't alerted ahead of clearing by context editing, the Claude API's beta feature for pruning stale tool output. Developers have two safeguards. One is testing whether the model saves important details to memory early enough. The second keeps a particular tool's results out of the clearing, by listing that tool in `exclude_tools`.